`always_ask`, the default for MCP tools, pauses a tool call until it is approved, and so does `auto` when it reaches no determination. In a Claude Managed Agents scheduled deployment (beta), no client is attached when a run fires. Such calls have to be answered from a `session.status_idled` webhook handler; otherwise the run waits indefinitely. One caveat applies when async tools are enabled with `async_tools: {type: "enabled"}`: that webhook might not fire for the paused call, so the events of `running` sessions need to be listed as well.